**I noticed the Claude Corps Cohort 2 host webinar ran live twice. Was it a part one and part two, and what happened if someone signed up but couldn't attend?**

It wasn't split into parts. The live webinar "Claude Corps Cohort 2: How to Become a Host Organization" was offered in two sessions that covered the same content. Everyone who registered was promised the recording. The live event, a walkthrough by Anthropic, CodePath and Social Finance for organizations that applied to host Claude Corps fellows, also included an open Q&A, where attendees were invited to bring questions about hosting, intake, matching and contracts. The webinar is now listed as on demand.